Which drug, which condition and which planned primary endpoint: these are the details to state when asking Claude for a clinical trial protocol. A team preparing a Phase 2 study can put the first two into this request, "Use the Clinical Trial Protocol skill to draft a Phase 2 protocol for [drug] in [condition] from the attached files. Follow our template and save the draft as a Word document.", and then give its planned primary endpoint in the same message. The request points Claude to the sample Clinical Trial Protocol skill.